Silent-step counting is a harness technique for getting Claude Fable 5.2 to communicate during long agentic turns. The harness, meaning the code that runs the agent loop, tracks consecutive tool-calling steps that contain neither a `text` block nor a `thinking` block with text. Once several such steps occur in a row, it appends a reminder asking for an update. The count requires `thinking.display` set to `"updates"` (beta, `thinking-display-updates-2026-08-18` header) or `"summarized"`. At the default, `"omitted"`, all `thinking` blocks are empty.